**What does `anthropic_federation_rule_workspace` actually do?**

It enables a federation rule for one specific workspace. The resource belongs to the Anthropic Terraform provider, which manages an Anthropic organization and Claude Managed Agents resources as code and is installed from the source address `anthropics/anthropic`. Each instance of the resource pairs a single rule with a single workspace, using two arguments:

```terraform
resource "anthropic_federation_rule_workspace" "example_federation_rule_workspace" {
  federation_rule_id = anthropic_federation_rule.example_federation_rule.id
  workspace_id       = "wrkspc_01AbCdEfGhJkLmNpQrStUvWx"
}
```

The provider is in public beta. Anthropic describes it as beta pre-release software and warns that, as development continues, there may be breaking changes that require updates to your configuration.